Amazon S3 and Google Cloud Storage are the two services where a platform's customer can keep a bucket for the safety data from their Claude traffic. Here, a platform is a business that serves its own customers with Claude. The customer does not have to supply a key to do this, since a customer-held key is optional. The feature that offers this arrangement is Enterprise Frontier Safeguards (EFS).